**A repo dropped off our Claude Tag Bundle. Do these changes happen silently?**

*I always figured the lists just got overwritten with no trace, so I've only been diffing snapshots.*

They leave a trace. A change to a Claude Tag Bundle's repositories, meaning the GitHub repositories the Bundle lets Claude write to or only read from Slack, records an event in the Claude Tag Activity Feed. The Claude Tag Activity Feed events reference is where you look up which event a repository change records. One possible cause of a missing entry is an update through the Claude Tag API (beta, Claude Enterprise organizations only), which removes every repository left out of a list it sends.